**Printing whole event objects from a subagent's stream is unreadable. How do I pull out only the words, and when should my loop stop? Claude Managed Agents, Python.**

Branch on `event.type`. The agent's words arrive in `agent.message` events, whose `content` is a set of blocks, so print `block.text` only where `block.type` is `"text"`. Break on `session.thread_status_idle`, the event that means the agent on this thread is awaiting input.

```python
with client.beta.sessions.threads.events.stream(
    thread.id,
    session_id=session.id,
) as stream:
    for event in stream:
        match event.type:
            case "agent.message":
                for block in event.content:
                    if block.type == "text":
                        print(block.text, end="")
            case "session.thread_status_idle":
                break
```

Here `thread` is the subagent's session thread. The stream in this beta API doesn't replay, so messages sent before you connected won't print.